A principal at a newly raised fund is about to run her first company write-up past Claude. She wonders how it could know what size, sector and price her fund looks for, and whether she will have to repeat all of that for every opportunity.

The `deal-screening` skill in Anthropic's anthropics/financial-services repository (private-equity plugin) covers both points. On a first screening, it tells Claude to ask for the fund's investment criteria upfront. The criteria are needed because the skill compares each deal with targets such as revenue range, sector fit, geography and valuation, and marks each one pass or fail.

The skill then says: "Save screening criteria in memory for future deals once confirmed". Saving depends on confirmation, so the principal states her criteria, confirms them, and the skill directs Claude to keep them for later deals.